**I've fiddled with the trace options on my Claude API telemetry destination. Is there a quick way back to the defaults, and can I change just one option otherwise?**

The `traces` body parameter of `POST /v1/organizations/telemetry_destinations/{destination_id}` does both. It carries the traces settings to change on the OpenTelemetry destination. Any setting you leave out of the object keeps its stored value, so this touches only `content_mode`:

```json
{ "traces": { "content_mode": "metadata_only" } }
```

For a full reset, send `null`, which puts every traces setting back to its create default:

```json
{ "traces": null }
```

Omitting `traces` entirely is different from `null`: it changes nothing.